Retiring an end user's whole vault by archiving it produces more than one webhook notification in Claude Managed Agents (beta). A vault holding a Slack token and a Notion key, for instance, yields `vault.archived` for the vault itself plus two credential-level events, one for each stored credential. Archiving only the Notion key directly yields one event of that credential-level kind. Its name, for both the direct route and the vault route, is `vault_credential.archived`.